"Group DMs aren't supported yet. Try a channel or a 1:1 DM instead." is what Claude Tag (Claude in Slack) replies when it can't answer in a particular group DM. There are two usual causes:

* Someone from another company is in the group DM through Slack Connect.
* The company uses Slack Enterprise Grid, and the group DM's members share no workspace.

Asking Claude in a channel or a one-to-one DM gets around it.